**Out of habit I open every Claude Managed Agents session with a `user.message`. This new session exists only to assemble one cleaned dataset. Same approach?**

Switch for this one. When a Managed Agents (beta) session has a single deliverable as its job, whether an artifact, a report, a PR or a dataset, the first event should be `user.define_outcome` rather than `user.message`. That event carries a description of the task and a rubric, meaning explicit criteria for the finished result. The harness then has the agent iterate, grades the dataset against the rubric, and lets the agent revise. If no rubric exists yet, draft a starter from the task description and tune it. Your `user.message` habit remains correct for conversational sessions.